**How Claude finds and contacts another Claude Code session**

Passing a finding from one Claude Code session to another takes two steps: locating the session and delivering the text. Claude handles both, either on its own initiative or because you asked, so there is no tool call for you to make and nothing to copy between terminals. Discovery is done with the `ListAgents` tool and delivery with the `SendMessage` tool. Together they implement cross-session messaging, available from v2.1.224 on macOS and Linux and v2.1.234 on native Windows.